Kenji runs a recipe chat app that shows Claude's reply as it is being written. Now and then a reply stops partway. His code watches for HTTP status 529, which he handles elsewhere for ordinary requests, yet that check never catches these interruptions.

He should look at the events inside the stream. According to the evaluation data in the Claude Cookbook guide "Retrieval augmented generation" (July 2, 2024), a streaming Claude API response may send an `overloaded_error` event during periods of high usage. That event corresponds to HTTP error code 529 in a non-streaming context, so the same condition shows up in two forms depending on how the request was made.

Kenji's fix is to have his stream handler recognize `overloaded_error` and route it to the logic he already uses for a 529 on non-streaming calls.